**Neither overlap nor separation can be assumed**

A script design that needs two calls to be in progress together has no guarantee from the API that they will be. A design that assumes calls touching the same files take turns is also unsafe, since such calls may execute simultaneously. Both points apply to async tools, in beta for Claude Managed Agents. For shell commands in a self-hosted sandbox, multiple `bash` calls may be open at once, and picking the shell for each is up to the worker.